Passages stored for later search are embedded by Voyage AI with a short lead-in when they are labeled as corpus text. The lead-in reads `"Represent the document for retrieval: "`, trailing space included, and it sits ahead of the original wording. For instance, an earnings notice that opens "Apple's conference call to discuss fourth fiscal quarter results..." reaches the model as "Represent the document for retrieval: Apple's conference call to discuss fourth fiscal quarter results...". The label that produces this behavior is the value `"document"` in the `input_type` parameter.